Collaborate mode is a Zoom Apps feature that provides real-time shared app state across all meeting participants. The `zoom-apps-sdk` skill of the Zoom plugin, in Anthropic's knowledge-work-plugins repository, describes it as letting participants share an app experience simultaneously and compares it to "Google Docs for Zoom Apps". By the skill's account, a change made by one user is seen by all participants in real time.